**I keep my meeting notes in Circleback. Is there any way to get Claude to look through them for me?**

Yes. Circleback has a listing in the Claude marketplace on claude.com, with the tagline "Search and access context from meetings." It is a connector, meaning an add-on that links Claude to an outside service, and its purpose is to bring context from Circleback into Claude. According to the listing, you can search and access meeting notes, transcripts, calendar events, emails, people, companies, and more. The reach therefore goes beyond the notes themselves: the transcript of a meeting, calendar entries, email, and information on people and companies are all named as things the Circleback connector covers. The listing page has an "Add to Claude" link, which opens in a new tab.